**Preparing stored attestation activities for grouping by control**

When your SIEM holds an activity whose `control` is `mdm_cowork_required_organization`, group it under `mdm_chat_required_organization`; that is rule S2 of the Security posture daily check in the Compliance API. When an activity carries an unfamiliar `action`, exclude it and have a person review that value once, not on every run. The recognized values are `cleared`, `lapsed`, `attested`, `changed`, and `renewed`, and the exclusion of all others is rule S1.